`POST /incidents/{id}/responder_requests` adds responders to a PagerDuty incident, and `POST /incidents/{id}/status_updates` sends a status update to subscribers if Status Dashboard is enabled. The pagerduty-api skill in Anthropic's claude-tag-plugins repository notes that neither path has a GET. Past requests appear in the incident's log entries as `responder_request_log_entry`, and past updates as `status_update_log_entry`. The responder request body, in shorthand, targets a user or an escalation policy:

```
{"requester_id","message","responder_request_targets":[{"responder_request_target":{"id","type":"user_reference"|"escalation_policy_reference"}}]}
```